**`npx promptfoo@latest view`**

`npx promptfoo@latest view` displays the results of a Promptfoo evaluation in a dynamic way. Promptfoo is the open source LLM evaluation toolkit used in the Claude Cookbook guide "Summarization with Claude" to assess summaries. The command is meant for use after an evaluation has been run and some results have been created.

```
npx promptfoo@latest view
```